**How should a script work out why the MCP Inspector CLI failed?**

*I've been grepping the output for words like "Unauthorized", and it feels fragile. Is there a better way?*

You can drop the text matching. Each non-zero exit code of the MCP Inspector CLI maps to a stable failure class, such as `3` for authentication or `4` for an unreachable server, so your script can branch on the number.

On any non-zero exit the CLI also writes an error envelope, a single JSON line, to stderr:

```json
{"error":{"code":"auth_required","message":"Unauthorized","status":401,"url":"https://api.example/mcp"}}
```

Since the envelope is one line, you can pull it out by merging the streams, keeping the last line and passing it to `jq`:

```bash
mcp-inspector --cli https://api.example.com/mcp --transport http --method tools/list \
  2>&1 | tail -1 | jq .error
```